**I figured the limit on sensitive questions in Claude smart reports only covers ones I type from scratch. If I start from a template question and edit it, can I point it at something like medical leave?**

No. Editing a template doesn't get around the rule. In smart reports on Claude Enterprise plans, you can't ask custom questions on restricted topics, and that applies equally to template questions you customize and to questions you write yourself. Medical leave falls under the health and medical category, which is one of the restricted topics, along with others such as protected characteristics, union activity, and political or religious views.

This guardrail is always on and can't be disabled. You can still customize templates and write your own questions about subjects outside the restricted topics.